A study-guide app pulls key dates from uploaded history readings into JSON, and teachers ask to see which passage backs each date. The developer turns on citations in the request that already carries the schema and gets a 400 error.

On the Claude API, JSON outputs (`output_config.format`, which holds Claude's response to a schema) are incompatible with citations. Citations work by interleaving citation blocks with text, and that layout conflicts with strict JSON schema constraints. The API therefore rejects a request that enables both, so one of the two settings has to come out.

Web search behaves differently. A request that combines web search with JSON outputs succeeds, but the resulting JSON carries no citations. If the app later adds web search to look up dates, its code shouldn't expect citations in that JSON, even though no error signals that they are missing.